**Seeing which proxy and client certificate a Claude Code session uses**

From inside an interactive Claude Code session, you can check the proxy URL in effect and whether your mutual TLS (mTLS) files loaded. A proxy value that couldn't be parsed is flagged as invalid and ignored in the **Proxy** row. For the certificate and key, presence is the signal: **mTLS client cert** and **mTLS client key** are listed only after a successful load, so an absent row points to a failure that the `claude --debug` log explains. The command that prints these rows is `/status`.